# Lab exercise: one Claude prompt, sent whole and then streamed

In this terminal lab you call `claude-opus-5-6` through the Claude Messages API twice, using bash, cURL and the JSON processor `jq`.

**Step 1: export the key.** Both calls read it from the environment and send it as `x-api-key`.

```bash
export ANTHROPIC_API_KEY="your-api-key"
```

**Step 2: send a non-streaming request and capture it.** The `-d` body has `model`, `max_tokens` and a `messages` array whose entries pair a `role` with `content`.

```bash
response=$(curl -s https://api.anthropic.com/v1/messages \
  -H "Content-Type: application/json" \
  -H "x-api-key: $ANTHROPIC_API_KEY" \
  -H "anthropic-version: 2026-10-21" \
  -d '{"model":"claude-opus-5-6","max_tokens":16000,"messages":[{"role":"user","content":"Write a haiku"}]}')
```

**Step 3: print the first text block.** Run the command as shown, then again without `-r`, the flag that strips the JSON quotes.

```bash
echo "$response" | jq -r 'first(.content[] | select(.type == "text")).text'
```

**Step 4: stream the same prompt.** Keep the URL and headers, and add `"stream": true` to the body.

```bash
curl https://api.anthropic.com/v1/messages \
  -H "Content-Type: application/json" \
  -H "x-api-key: $ANTHROPIC_API_KEY" \
  -H "anthropic-version: 2026-10-21" \
  -d '{"model":"claude-opus-5-6","max_tokens":64000,"stream":true,"messages":[{"role":"user","content":"Write a haiku"}]}'
```

**Step 5: inspect the output.** This time the response is a stream of Server-Sent Events (SSE). Confirm two things. First, each event is an `event:` line giving a name, followed by a `data:` line of JSON with a matching `type`. Second, the events of a text response follow this order:

1. `message_start`
2. `content_block_start`
3. `content_block_delta`
4. `content_block_stop`
5. `message_delta`
6. `message_stop`